Absorbance readings of 0.100, 0.125 and 0.150 taken at 0, 60 and 120 seconds can be written to CSV in three ways. They can occupy three rows under `sample_id,time_seconds,absorbance`. They can share one row, spread across columns `abs_0s,abs_60s,abs_120s` in wide format. They can also stay together in one cell as the JSON array `"[0.100,0.125,0.150]"`, a form only some systems support. ASM calls such time series and spectra data cubes, and the instrument-data-to-allotrope skill's flattening guide, in Anthropic's Bio-Research plugin, lists these options as their special handling.